Tracking how many tokens remain available over the course of a conversation helps a model manage its context more effectively, according to Anthropic, which calls the ability context awareness. On September 29, 2025, Anthropic said it enhances two Claude Developer Platform features, context editing (automatic clearing of stale tool calls and results) and the memory tool (file storage outside the context window). The model in which Anthropic said this awareness is built in is Claude Sonnet 4.5.